Claude Haiku 4.5 is the previous-generation Haiku model, and Anthropic still serves it. Its context window is 200K and its max output is 64K. Thinking on this model is manual extended thinking, controlled with `budget_tokens`. The `effort` parameter, which the successor Claude Haiku 5.5 supports, does not exist on Claude Haiku 4.5.